To lay out three tiers of a social studies lesson, Claude is instructed to build a single `table` block instead of stacking three labeled paragraphs. Below (Group A), At (Group B) and Above (Group C) head the columns, and four rows cover Entry point / grounding, Scaffolds / extension, Conferring move and Worksheet tasks. One `callout` in note style comes next, describing a misconception pattern and a prompt for the teacher, limited to 2 sentences per tier where one is needed. This layout is the Tier Design section of the teacher plan in Anthropic's `k12-lesson-differentiation` skill.